**Our teams have begun using Claude's new projects experience. Do I have to work out where each thread ran before I know which Compliance API endpoint holds it?**

You don't. Sessions in the new projects experience, meaning a project's conversation and its threads, are returned by the remote session endpoints wherever they run. Query `/v1/compliance/apps/sessions/remote` and look for the `product_surface` value `claude_projects`.

This differs from Cowork, for example, which lands in the local or the remote family depending on whether it ran on the user's machine or in the cloud. Coverage of the new projects experience is in beta. The endpoints are read-only, limited to Claude Enterprise organizations, and need a Compliance Access Key with the `read:compliance_user_data` scope.